**An output limit that stopped doing anything**

A data engineer once tuned Claude Code to cap how much text came back from long jobs running in the background. After an update, she changes the number and sees no difference. She wonders whether she mistyped something.

Her spelling is fine. Claude Code 2.1.277 removed the TaskOutput tool, which had already been deprecated. With that removal, two controls no longer have any effect: the `taskOutputMaxChars` setting and `TASK_MAX_OUTPUT_LENGTH`. Whichever of them she had set, a new value changes nothing on 2.1.277 or later.

Background results are still reachable. Claude reads a background task's output file with the Read tool instead. She can stop adjusting the two old controls and tell teammates who mention TaskOutput that it is gone.